How did the unchanged system score, how slow and token-hungry was each task, did the run stay near its estimate, and why did tasks fail? A person deciding whether to start folding subagents into one agent loop gets these answers together: the score; per-task latency, model calls and tokens; actual run tokens beside the earlier estimate; and a one-line cause, read from the trace, for each task that failed. In anthropics/single-agent-loop-kit, this report is the Found part of the check-in that closes Step 1: Baseline.